**Q: I've worked with Zoom's REST API for a while, and now I'm adding the Meeting SDK. My plan is to take the `join_url` and use it to join through the SDK. That works, doesn't it?**

That plan matches an error the Zoom plugin for Claude warns about. The partner-built plugin's guide on meeting links versus embedding lists, under its common mistakes, "Treating REST `join_url` as a way to join via SDK."

In the guide's terms, the `join_url` is a meeting link, meant for sending a user to the Zoom client or Zoom web client when no embedded UI is needed. The Zoom Meeting SDK serves a different case, embedding a meeting inside your app or getting SDK-level control over the experience. For embedding meetings correctly, the guide directs you to the plugin's `zoom-meeting-sdk` skill.